Matching on status code and error type, the usual rule for Claude Compliance API errors because messages might be reworded over time, falls short for local sessions (those run on users' machines). An unreadable session and unavailable endpoints both arrive as a 404 `not_found_error`. Only the text shows which one occurred: `Local session not found.` concerns the requested ID, and `Local sessions are not available.` concerns the endpoints themselves.